A newsletter editor's research helper only has to read web pages. Its developer has been going through the built-in tools and switching off each one she thinks is unnecessary, and she suspects she has missed some.

Claude Managed Agents (beta) recommends working in the opposite direction, so that the agent holds the smallest tool set. On the agent toolset, set `default_config.enabled` to `false`, and then enable the tools that the agent needs. The field is `defaultConfig.enabled` in the Java and PHP SDKs and `DefaultConfig.Enabled` in C# and Go.

For the research helper, she turns the default off and enables `web_fetch`, adding `web_search` if the agent has to find pages too. Tools that she never enables stay off.